`IMeetingBOController` is the breakout-room controller of the Zoom Windows Meeting SDK. The Zoom plugin's architecture guide, in Anthropic's knowledge-work-plugins repository, shows it beside the controllers for webinars, Q&A, polls and surveys, the whiteboard and live streaming, all obtained from an `IMeetingService` pointer named `meetingService`:

```cpp
IMeetingBOController* boCtrl = meetingService->GetMeetingBOController();
IMeetingWebinarController* webinarCtrl = meetingService->GetMeetingWebinarController();
IMeetingQAController* qaCtrl = meetingService->GetMeetingQAController();
IMeetingPollingController* pollingCtrl = meetingService->GetMeetingPollingController();
IMeetingWhiteboardController* whiteboardCtrl = meetingService->GetMeetingWhiteboardController();
IMeetingLiveStreamController* liveStreamCtrl = meetingService->GetMeetingLiveStreamController();
```